# Short-answer quiz for Inference hooks administrators

Inference hooks send governed requests to an organization's AI security server, which allows or denies them before inference. Cover the answers and try each question.

**1. A security analyst wants to configure the hook. What decides whether they can?**

The organization must be on Claude Enterprise, and the person needs the `organization:manage` permission. Only the Owner and Primary owner roles hold it.

**2. A user says their voice call dropped with a vague error. Could the hook be responsible?**

Yes. A denial in voice mode usually ends the call with a general error message, and the server's deny reason is not displayed. Voice prompts and tool calls do go to the endpoint, but a small share of tool calls doesn't, so voice needs other controls besides Inference hooks.

**3. Can the server judge an uploaded file while Send file content is off?**

It can allow or deny the file by its Microsoft Purview sensitivity labels (MIP labels). File checks are in beta and don't cover every upload.

**4. Which Claude Code command returns a user to the point before the denied content entered?**

`/rewind`. The user selects the prompt that first brought the content in, picks **Restore conversation** if asked, and edits or clears the prompt that comes back. `/clear` starts over.

**5. In Claude Tag on Slack, which comes first: the restart or the cleanup?**

The cleanup. The user edits the denied message, or deletes it if it is a reply, and then sends `@Claude !restart` on its own in the thread or at the channel's top level, wherever Claude was answering. The new session rereads the messages that remain in Slack.